A help-desk product lets users flip from Claude Haiku 5.5 to Claude Fable 5.1 in the middle of a ticket. While hunting for code that rewrites history, the developer adds this toggle to her list of edits to remove.

It does not belong on that list. Both models have preserved thinking, where each `thinking` block's `signature` records the conversation that produced it and the model that produced it. The Claude API runs two separate checks. The prefix check recomputes the record of the `system` prompt, the tool set and the earlier messages, and requires a match. The model check decides whether the current model can read the block at all.

Switching models changes none of the compared prefix, so it is tier 0, the category for things that are not edits. She drops it from her prefix fixes and treats readability after a switch as a model-check question.